`'debug'` logging in the Anthropic TypeScript SDK covers HTTP requests and responses with their headers and most bodies, but three groups of bodies are left out:

* error responses that the SDK retries
* file uploads and file downloads
* streamed responses

The streaming group has one exception. When the SDK can't parse an event, that event is logged. The level is set with the `logLevel` client option or the `ANTHROPIC_LOG` environment variable.